A drone survey firm hosts its flight-log MCP server on a private host, `mcp.example.com`, whose DNS records the firm controls. A new hire drafts settings for the self-hosted Claude Managed Agents server and gets them backwards: a bare hostname in the allowed list, and a hostname with `:443` in the private list.

The draft is part of setting up workload authorization grants (WAG, in beta), which get each agent its own OAuth token. The two settings treat ports in opposite ways:

- **`mcp.allowed_hostnames`:** name each port in use, as in `mcp.example.com:443`. An entry with no port allows every port.
- **`mcp.private_hostnames`:** leave the port out, as in `mcp.example.com`.

A new private host is listed under `mcp.private_hostnames` in addition to the allowed list, and that applies if you control its DNS records, as this firm does.